**Predicting whose hooks win between duplicate plugins in Claude Code**

Suppose you enabled two plugins in Claude Code, each from its own marketplace, and their manifests declare one identical `name`. To work out whose hooks will run, ask whether your organization's managed settings switch on either copy. If they do, that copy wins. If they switch on neither, the earlier-loaded copy wins. The winner is called the copy that holds the name, and the loser's hooks don't run.